**Q: Race conditions, XSS, bad dependencies: covered by claude-code-security-review?**

All three appear among the vulnerability types that the GitHub Action's README says it detects. Race conditions fall under business logic flaws, next to time-of-check-time-of-use (TOCTOU) issues. Cross-site scripting (XSS) is covered in its reflected, stored and DOM-based forms. Vulnerable dependencies belong to the supply chain category, which also includes typosquatting risks.

The README names two further categories worth knowing. Configuration security covers insecure defaults, missing security headers and permissive CORS. Code execution covers RCE via deserialization, pickle injection and eval injection.